Two candidates for a job-ad rewriting tool on the Claude API landed right beside the required score: one slightly above, one slightly below. The developer's instinct is to ship the first and bin the second.

Under the rules of a measured latency search, which compares many latency changes on an eval, neither call is made yet. The quality bar test cuts both ways. Any configuration whose point estimate sits within the noise of the bar gets another pass before it is labelled a pass or a fail, whichever side it fell on. The noise is the gap seen when the current setup was run twice side by side over the same tasks.

After the extra pass, a candidate that has moved clear of the noise can be called. One that remains inside it goes into the report as undecided.